**Delay, validate, log: three practices for the computer use tool**

`click_and_wait`, `validate_action` and `log_action` are example Python helpers for three recommended practices when implementing Claude's computer use tool. The first pauses briefly after an action, since some applications need time to respond. The second checks that a requested action is safe and valid before it runs, for instance by rejecting a `left_click` outside the display. The third records each action's type, params and result for troubleshooting.

```python
def click_and_wait(x, y, wait_time=0.5):
    click_at(x, y)
    time.sleep(wait_time)  # Allow UI to update


def log_action(action_type, params, result):
    logging.info(f"Action: {action_type}, Params: {params}, Result: {result}")
```